Client-side fallback fills the gap left when the Claude API can't retry a refusal for a particular model or platform. It's beta SDK middleware, so it serves developers who call Claude through an SDK. It also appeals to anyone who wants control: the developer chooses the fallback models, and each conversation can be kept on the model that ended up answering. Where server-side fallback is available, that option is recommended instead, since it needs only one request.